**Unchanged 1-hour request over 5-minute cache entries**

A 1-hour prompt cache request with no new content reads whatever 5-minute entries a conversation already has, but it does not convert them into hour-long entries. Anthropic's tests of October 21, 2026, on Claude Fable 5.1, Claude Opus 5.5, Claude Sonnet 5.5 and Claude Haiku 5.5 saw the read succeed 31 times out of 31. When the identical request was repeated 8 minutes later, it read nothing in all 12 trials.